An AI steering committee, as described in Anthropic's Enterprise AI Transformation Guide, is a group representing critical business functions and decision-making authority, and assembling it is where successful change management begins. The guide says it should include the CEO or another C-suite sponsor who can remove organizational obstacles, functional leaders who understand operational realities, technology executives who grasp implementation requirements, finance representatives who track ROI and manage budgets, and legal or compliance leaders who can establish governance frameworks.